**A colleague at another company sees contribution numbers in Claude Code Analytics, but our dashboard only has usage. Is it broken? And what is it collecting, given that we have zero data retention?**

Nothing is broken. Contribution metrics are not available to organizations with Zero Data Retention (ZDR) on Claude for Enterprise, so your analytics dashboard shows usage metrics only.

As for collection, Claude Code Analytics sits outside ZDR. It does not store prompts or model responses, but it does gather productivity metadata, such as account emails and usage statistics. That metadata follows standard data retention policies even though your organization has ZDR enabled.